**Q: We're designing a support tool: live chat by day, a huge overnight job, and the same product manuals referenced everywhere. Which Claude Platform on AWS features map to that?**

Each need has a supported feature on Claude Platform on AWS.

- **Live chat:** full SSE (server-sent events) streaming delivers responses in real time.
- **Overnight job:** batch processing accepts batch requests for high-throughput workloads.
- **Manuals:** the Files API lets you upload files and reference them across requests.
- **Repeated context:** prompt caching stores tools, system prompts and message history to reduce latency and cost.

All prompt caching capabilities are available: the 5-minute TTL (time to live), the 1-hour TTL and automatic caching. Files API and Messages API calls need the `anthropic-workspace-id` header, which names the target workspace.